The Analytics & Search Console Skills plugin from Automations.app covers diagnosis and testing for users of Google Analytics 4 (GA4) and Google Search Console. According to its Claude plugin marketplace listing, it diagnoses bounce rate, CTR and attribution. It also uses Poptin to test what drives qualified leads, purchases and revenue, with the condition that Poptin is used when relevant.